Marina staff ask a C# assistant when the harbor will be deep enough for a keelboat. If the tide service is down, Claude (claude-opus-5-6) receives the bare HTTP exception message. The developer wants to choose the wording and keep a record of the failure.

The C# SDK's tool runner (beta) executes tools for Claude but has no hook for inspecting a result before it is sent. The place to act is the tool's `Run` delegate: wrap the external call in try/catch and throw `BetaToolError`. The runner turns it into a `tool_result` with `is_error: true` and the content you supplied.

```csharp
Run = async (toolUse, cancellationToken) =>
{
    try
    {
        return await FetchTides(toolUse.Input["harbor"].GetString()!, cancellationToken);
    }
    catch (HttpRequestException ex)
    {
        // Log here to inspect the failure before Claude sees it.
        throw new BetaToolError($"Tide service unavailable: {ex.Message}");
    }
},
```

`FetchTides` is the app's own method.